The Oxford Justice Innovators Programme is Anthropic's 12-month program with the Oxford Institute of Technology and Justice and Microsoft, supporting up to 10 innovators expanding access to justice. On October 28, 2026, Anthropic said its access-to-justice work in Claude for Legal builds on this program. It also said it was funding public interest groups building access-to-justice artifacts (interactive tools used in Claude) and legal education programs teaching future lawyers to build with Claude.